The operations manager of a translation bureau sends Callum three requests about Claude Desktop: give everyone the same internal tool connection, cap how much each translator uses, and show a notice in the app.

Callum handles all three in the Enterprise Admin Console, where Anthropic hosts Claude Desktop 3P settings, under **Organization settings > Desktop 3P**.

The tool connection belongs on **Connectors**, the page for managed MCP servers, built-in connectors, users' own MCP servers, and desktop extensions. The cap belongs on **Limits**, which sets a per-user token limit and its window, and also automatic deletion of idle sessions. The notice belongs on **Appearance**, home to the banner, end-user attribution, feature announcements, and deprecation warnings.

These pages can be saved only once the **Connection** page is saved, and devices apply a setting only on a release that supports it.